Dana leads a backend team whose developers run Claude Code in terminals, IDEs, and scripts, not inside Claude Desktop. After she changed the organization's settings, she started messaging each developer to ask whether their tool had fetched the update.

Usage analytics in the Enterprise Admin Console, for Desktop 3P deployments, records this. Claude Code outside Claude Desktop downloads the organization's settings at sign-in, at each start, and every hour while a session stays open. Anthropic records those downloads under two conditions: the **Report desktop usage to this organization** switch is on, and the member is one whom the organization allows to sign in from Claude Code. Dana then reads the last settings download per member on the **Desktop usage** page. A download confirms receipt only, not that the settings apply.